Reasoning generated in one account does not travel to an unlinked one when it was written by Claude Sonnet 5.6, Claude Opus 5.6, Claude Mythos 5.2, Claude Fable 5.2 or Claude Haiku 5.5. Their `thinking` blocks are usable solely by the producing account and accounts linked to it. For blocks from Claude Mythos 5.2, Claude Fable 5.2 or Claude Haiku 5.5, the Claude API and, where offered, Google Cloud Vertex AI identify the resulting drop with the reason `organization_binding_mismatch`.